**What Prompt Caching Saves in the Claude API**

A request to the Claude API involves more work than the visible reply suggests. When Claude receives a message, it does not begin writing immediately. It goes through four steps in order:

1. It tokenizes the prompt, breaking it into smaller pieces called tokens.
2. It creates embeddings for each token.
3. It adds context based on the surrounding text.
4. It generates the output text.

Steps one to three are preprocessing, and they operate on the input message only. Step four produces the reply that Claude returns.

When caching is not enabled, the preprocessing is discarded. Once the response has been sent, Claude throws away the tokenization, the embeddings and the context analysis.

The cost of discarding shows up in follow-up requests. Suppose a server sends Claude the message "Summarize this long text:" followed by the text, and receives a summary. The user then wants a more focused version. The follow-up request contains three messages: the original request with the long text, Claude's summary, and a new user message asking for more focus. The long text is the same one that Claude analyzed moments earlier, yet without caching Claude repeats all of the preprocessing on it.

Prompt caching is the Claude API feature that removes this repetition. It saves the computational work from earlier requests and reuses it when the same content is sent again, which makes responses faster and text generation cheaper. The saved work is the input preprocessing of steps one to three, as distinct from the final step of generating output.